Skills work as plugins in Claude's unified Plugins experience, which brings plugins, skills, and connectors onto one page. There are two ways to use a skill in chat: click the "+" button, or type "/". Sharing skills remains possible after the change. This experience is already in place on Free, Pro, Max, and Ultra plans, starts its gradual rollout to Team plans on November 30, 2026, and arrives on Enterprise plans in the following weeks.